Whenever a Claude request fails, Tomasz's Java billing assistant searches the exception text for keywords to guess what went wrong. He also wants more detail about why a response stopped.

The Anthropic Java SDK added both. Version 2.19.0 (2026-03-31) added an `errorType()` method to `AnthropicServiceException`, so his handler can call that method instead of matching strings. Version 2.20.0 (2026-04-01) added structured `stop_details` to message responses. Upgrading to 2.20.0 gets him the pair.

A later change matters if he uses beta messages. Version 3.27.0 (2026-12-22) made `stopDetails()` on beta messages return the `BetaStopDetails` union, so the type needs checking first. A refusal's category is read like this:

```java
message.stopDetails().flatMap(BetaStopDetails::refusal).flatMap(BetaRefusalStopDetails::category)
```

Libraries built against an earlier version that read `stopDetails()` on a beta message need rebuilding, or they can throw `ClassCastException`.